Most blocks for dangerous cloud calls, which Claude Code's self-hosted Agent Proxy turns on through `SELF_HOSTED_AGENT_PROXY_BLOCK_DANGEROUS_CLOUD_CALLS`, leave one secrets file entry uncovered: the one that adds Google Cloud ID tokens to sessions' requests. For that reason, Google's API hosts don't belong in the `allowed_hosts` of an entry with `identity: gcp_id_token`. The rule runs the other way for a `gcp_access_token` entry, which should list Google's API hosts only.